Screen or app sharing and share settings in the Zoom Meeting SDK are handled through `GetMeetingShareController()`, which yields `IMeetingShareController`. For choosing an audio device, using VoIP, or muting and unmuting, the getter is `GetMeetingAudioController()` and the interface is `IMeetingAudioController`. Spotlighting, pinning, virtual backgrounds and turning video on or off lead to `GetMeetingVideoController()` and `IMeetingVideoController`. The singleton hierarchy guide in the Zoom plugin of anthropics/knowledge-work-plugins lists all three as cross-platform rather than Windows-only.